Writing Java for a theatre's prop-inventory agent, a developer finds no SDK option for attaching the agent's signed identity to an MCP server entry. For self-hosted Claude Managed Agents, the SDK doesn't have the `auth` or `agent_token_header` fields, which send the server-signed agent token.

Two routes work: add the field to the entry as an extra field, or send the request as plain JSON. The Python, TypeScript, Go, Java, PHP and Ruby SDK pages show how to send extra fields, though some show them only at a request's top level. In that case, make `mcp_servers` itself the extra field and send the whole list:

```json
[
  {
    "type": "url",
    "name": "tickets",
    "url": "https://mcp-gateway.example.com/tickets",
    "auth": {
      "type": "agent_token",
      "audience": "https://mcp-gateway.example.com"
    }
  }
]
```

An `agent_token_header` field goes inside its entry the same way.